**I was about to build a classifier that decides which requests deserve reasoning from Claude. Does the API handle any of that already?**

Look at adaptive thinking first. In the Messages API you request it like this with the Python SDK:

```python
client = anthropic.Anthropic()

response = client.messages.create(
    model="claude-opus-5-6",
    max_tokens=16000,
    thinking={"type": "adaptive"},
    messages=[{"role": "user", "content": "Why does this loop never exit? ..."}],
)
```

Under adaptive thinking, the amount of reasoning follows the request. A question with a one-fact answer draws little thinking or none, while a tricky bug draws a long stretch of it. Tool use adds another opportunity: Claude can think again after each tool result comes back. That behavior has its own name, interleaved thinking.